Update User is an endpoint in the beta organization (users) part of the Claude API. It is called as `POST /v1/organizations/users/{user_id}` on the host `https://api.anthropic.com`, and its job is to update the organization role of an existing member. A request names the member in the URL path and carries the new role in the JSON body.

```
POST https://api.anthropic.com/v1/organizations/users/{user_id}
```